**Having a Claude Agent SDK agent write and run unit tests**

"Write unit tests for utils.py, run them, and fix any failures" is a task with an execution step in the middle: the tests have to run before failures can be fixed. In the Claude Agent SDK, running commands in the terminal is the job of the `Bash` tool, so enable it before trying this kind of prompt. In TypeScript:

```typescript
import { query } from "@anthropic-ai/claude-agent-sdk";

for await (const message of query({
  prompt: "Write unit tests for utils.py, run them, and fix any failures",
  options: {
    allowedTools: ["Read", "Glob", "Bash"],
    permissionMode: "acceptEdits"
  }
})) {
  console.log(message);
}
```